Events from a Managed Agents thread come back from the Claude API sorted by their `processed_at` timestamp. Each item has the type `BetaManagedAgentsSessionEvent`. Code that calls the beta List Session Thread Events endpoint finds this ordered array under the `data` key of the response body, a field that the API marks as optional.